A Claude Code plugin command that has to look up records through a Model Context Protocol (MCP) server and show them to the user can follow four steps in order. First it calls a search tool with filters, for example `mcp__plugin_api_server__search`. Next it applies any additional filtering locally, a step taken only when needed. It then processes every result, and finally formats the results and displays them. The steps are labelled Search, Filter, Transform and Present. The plugin-dev toolkit's mcp-integration guide, tool-usage.md in the anthropics/claude-plugins-official repository, lists this sequence among its common patterns under the name "Search and Process".